Ben doesn't write mods; he only uses one that a coworker installed. Shortly after pressing Esc to stop Claude in an interactive Claude Code session, he sees a toast that says `type a message to continue` and wonders what is waiting on him.

The toast can appear when a mod's call is refused after an interruption. The calls that can trigger it are `$.session.send` to a subagent that finished or to an agent team teammate, and `$.tool.call` of Bash with `run_in_background: true`, Monitor, or CronCreate. Once a user stops a running turn, Claude Code refuses mod calls that start new work until the next input.

Sending a message at the prompt ends the refusals. The refused call isn't repeated automatically, though; the mod's author has to retry it from a `turn.complete` hook. This handling requires Claude Code v2.1.304 or later.